# Resolving Claude Code settings for the current or another directory

Called with no arguments, the TypeScript Agent SDK's alpha `resolveSettings()` function resolves project and local settings relative to `process.cwd()`, the working directory of the process. No field is mandatory in the one options object it accepts. To inspect the Claude Code settings of a different project, point the lookup at that directory with `options.cwd`.

```typescript
import { resolveSettings } from "@anthropic-ai/claude-agent-sdk";

const here = await resolveSettings(); // uses process.cwd()
const elsewhere = await resolveSettings({ cwd: "/path/to/project" });
```